**What is Tasklet, and how is it different from a normal workflow automation tool?**

Tasklet is a North American productivity software startup whose product is built on the Claude Platform. Anthropic's case study on the company describes most workflow automation tools as making users map every branch and handle every edge case, then start over when something unexpected happens. In Tasklet, a user describes what an agent should do, and the agent reasons through how to get it done. Everything runs in the cloud, so Tasklet's agents keep working 24x7, including after the user closes their laptop.